**Q: Which arguments belong on the `messages.create` call inside a Claude agent's `while` loop? A trimmed-down set, I assume?**

It's the same set as the opening request. In the agentic loops of Anthropic's tool-using agent tutorial, written with the Python SDK, every call passes the model, the token limit, the tool definitions and the conversation history, whether it comes before the loop or inside it:

```python
import anthropic

client = anthropic.Anthropic()

response = client.messages.create(
    model="claude-opus-5-6",
    max_tokens=1024,
    tools=tools,
    messages=messages,
)
```

`tools` is the array of tool definitions, and `messages` is the running list that grows with each assistant reply and tool result. The client is created once with `anthropic.Anthropic()`, which reads `ANTHROPIC_API_KEY` from the environment. The tutorial's single-tool loop also adds `tool_choice={"type": "auto", "disable_parallel_tool_use": True}` to each call, and the two-tool loop omits it.